**Reads and deletes phrase it differently**

A wedding-planning agency's admin panel lists each Claude project's members and offers a remove button. For one project, both actions fail through the Compliance API with 404, but the logged text differs, and the developer suspects two bugs.

The wording depends on the endpoint. The project detail, attachments and collaborators endpoints return `No project is found with the provided id.` A call to `DELETE /v1/compliance/apps/projects/{project_id}` returns `No project found with provided id, or it has already been deleted.` Both have type `not_found_error` and normally mean that the project ID does not exist or the project has been deleted.

Neither message proves it. The API doesn't return every project in the new projects experience, so either error can appear for a project that still exists. Before the panel labels the project as gone, it should reconcile against recent `claude_project_created` or `claude_project_deleted` activities in the Activity Feed.